Managed Agents, on Claude Platform, lets an agent receive Agent Skills through either of two routes. Agent Skills are reusable packages of instructions and resources that extend Claude. The first route works at the agent level: attach the Skills in the agent's `skills` array. The second works through the session: mount a GitHub repository on it and load the Skills from that repository.